D&B Risk Analytics, the Dun & Bradstreet plugin in the Claude marketplace, lists 24 tools. Their names follow a single pattern: each begins with "RA" and ends with "Tool". The list opens with `RAPortfolioTool`, `RASearchTool` and `RAOverviewTool`, and `RAHistoryTool` appears near the end. The listing gives the tools by name only.